A cheap model that may ask a stronger one for help still has to notice when it needs help, unless some inexpensive signal decides that for it. In a Claude Cookbook claims eval published August 9, 2026, no such signal existed. Low-effort Sonnet consulting Opus passed 8/10 twice ($0.0754 and $0.0498 per task), and Haiku consulting Opus passed 9/10 and 7/10 ($0.1266 and $0.0952). Some misses were recovered, yet cached medium-effort Sonnet alone stayed ahead with 10/10 near $0.050. The Claude API feature behind these consults is the advisor tool.